While Claude Code was editing files, release manager Jonas queued a shell command and then a message:

```bash
! npm test
```

He changed his mind about the tests and pressed `Up`, the key that takes back queued entries from the first line of the input box. The message returned, but the test command stayed in the list.

Claude Code takes back queued `!` shell commands only when the input box is empty and nothing else is queued. When both conditions hold, it also switches the input box to shell mode, the mode that runs commands directly without going through Claude. Otherwise the command stays in the queue, listed with its `!` prefix, and runs after the turn ends. Jonas had a message queued too, so `npm test` stayed.